**Our eval suite for a commerce agent has plenty of cases where it must say no. If those all pass, we've met the commerce-trust-safety guidance, correct?**

Not yet. The commerce-trust-safety skill, from the commerce-builder plugin in anthropics/commerce-agents, has a second rule for adversarial evals: every refusal case needs a should-serve counterpart in the same niche. A should-serve case is one where the agent is expected to help. Pairing the two lets the suite catch over-refusal too, where an agent declines requests it ought to handle. A suite made only of refusal cases would be passed by an agent that refuses everything. For this rule the skill points to another skill, commerce-evals.